Several older billing services at Daniel's company can't accept v2.0 tokens, so their shared Microsoft Entra ID API registration must stay on v1.0. He still wants the MCP server, hosted on a vendor's hostname, to work as a Claude connector. Entra by default rejects a URL on an unverified domain as an Application ID URI while the registration issues v1.0 tokens.

Two options leave the shared registration on v1.0. With a separate app registration, which requires that the MCP server accepts v2.0 tokens, Daniel creates a registration for the MCP server alone, exposes a scope on it, sets the token version and registers the URL there, and has clients request that scope. With a custom domain, he serves the MCP server from a domain verified in his tenant and registers that URL. A third option is the `use_guid` property on the `aud` optional claim.